A scheduled run that failed to create its session yesterday won't be reported by webhook if no Claude Managed Agents (beta) endpoint was subscribed to `deployment_run.failed` when the event was emitted. Adding the type now brings no backfill of that missed event. Put event types on an endpoint before they matter, because delivery reaches only the endpoints subscribed at emission time. This rule is called subscription scope.